# Troubleshooting: a new Claude Code plugin marketplace fails to validate or install

Two mistakes in `.claude-plugin/marketplace.json` account for most failed installs from a new Claude Code marketplace. One is a relative `source` path written from the wrong directory. The other is an entry `name` that does not match the `name` in the plugin's `plugin.json`, known as the manifest name. Match your message to one of the cases below.

**`Path contains "..": ./../plugins/my-first-plugin`**

This comes from `claude plugin validate`, which marks the entry as invalid because its relative `source` includes `..`. Rewrite the path from the directory that contains `.claude-plugin/`, for example `"./plugins/my-first-plugin"`.

**`Source path does not exist: <path>`**

This comes from `claude plugin install`, not from validation. A relative `source` that points at a missing directory passes `claude plugin validate` and fails only at install. The `<path>` in the message is the absolute location that Claude Code checked, so compare it with where the plugin directory really is.

**`Plugin "<manifest-name>" not found in marketplace "<marketplace>"`**

Claude Code reports this when the entry name and the manifest name differ and someone tries to install by the manifest name. Change one of them so that both names are identical.

Because the two path errors appear at different commands, run both after a fix:

```bash
claude plugin validate ./my-marketplace
claude plugin install my-first-plugin@my-marketplace
```

The install command works once the directory has been registered with `claude plugin marketplace add ./my-marketplace`.